**How to forward Claude Code permission prompts to a chat platform (TypeScript)**

These steps apply to a two-way Claude Code channel, an MCP server that bridges a session and a chat platform (research preview; Team and Enterprise organizations must enable channels). They assume that `mcp` is your `Server` from `@modelcontextprotocol/sdk`, that it authenticates senders and declares `claude/channel/permission`, and that `send()` is your own function for posting to the platform.

**Describe the notification.** `setNotificationHandler` routes on the `z.literal` given for `method`, so one Zod schema both validates the payload and selects the handler.

```ts
import { z } from 'zod'

const PermissionRequestSchema = z.object({
  method: z.literal('notifications/claude/channel/permission_request'),
  params: z.object({
    request_id: z.string(),
    tool_name: z.string(),
    description: z.string(),
    input_preview: z.string(),
  }),
})
```

**Register the handler.** Place this code between the `Server` constructor and `mcp.connect()`. Claude Code invokes it with those four fields each time a permission dialog opens.

```ts
mcp.setNotificationHandler(PermissionRequestSchema, async ({ params }) => {
  send(
    `Claude wants to run ${params.tool_name}: ${params.description}\n` +
    `${params.input_preview}\n\n` +
    `Reply "yes ${params.request_id}" or "no ${params.request_id}"`,
  )
})
```

**Keep the ID verbatim.** The last line tells the person exactly what to type, and the ID in it is what your inbound handler later parses out of the reply.

**Show the arguments.** Include `input_preview` whenever the message has room. It holds what the tool will actually be called with, while `description` for a Bash call can be nothing more than "Run shell command", which reveals no part of the command.

**Distrust the text.** Handle both `description` and `input_preview` as untrusted input when you format them for your platform.